**Do empty Claude API responses use up rate limits?**

They do when the emptiness comes from a refusal. A service that sees many 200 responses with nothing in `content` and `stop_reason: "refusal"` is seeing requests declined before generation yielded any output. There is no partial text to salvage from them. For rate limit purposes the timing makes no difference, because the Claude API counts a refused request whether it was declined at the outset or after some blocks had been produced.